The example memory setup in Anthropic's guide "Building always-on agents" is a directory of files with two loading rules. Three files, `instructions.md`, `index.md`, and `reported.md`, are loaded at the start of every run, which is the guide's term for one period of the agent's work. Two folders, `notes/` and `progress/`, are read only when needed. The agent writes to this memory during the run. The guide presents the layout as one example setup.